`claude_meetings_member_connectors_enabled` and `claude_meetings_voice_requests_enabled` are two update types in the Claude Compliance API, found in the `updates` array of a `ClaudeOrganizationSettingsUpdated` activity returned by `GET /v1/compliance/activities`. The first reports a change to the setting that lets Claude use a member's connectors when that member asks during a meeting. The second reports a change to the setting that lets members ask Claude out loud, in meetings, for what needs their connectors. Each has an optional `current_value` and `previous_value` holding a boolean or null.

```json
{
  "type": "claude_meetings_member_connectors_enabled",
  "current_value": true,
  "previous_value": false
}
```